**Reading every page of memory stores**

Collecting more memory stores than fit in one response takes repeated calls to the Claude API's beta `GET /v1/memory_stores` endpoint (List Memory Stores). The first call carries no pagination value. Its response supplies a token such as `page_MjAyNS0wNS0xNFQwMDowMDowMFo=`, and the client sends that token back to get the second page, repeating the step until the response gives `null` in place of a token. The token arrives in the response field `next_page` and goes out in the query parameter `page`.